A developer who holds a Claude model alias and wants the model ID behind it can ask the API directly. Putting the alias in a request to `GET /v1/models/{model_id}` returns a response that resolves the alias to a model ID. The same call also serves anyone who simply needs details about a particular model. In the Claude Models API, this endpoint is named Get a Model.